Three identifying headers accompany Claude API responses: `request-id`, `anthropic-organization-id`, and `anthropic-workspace-id`. The first is a globally unique identifier for the request, for example `req_018EeWyXxfu5pfWkrYcMdjWG`, and it should be quoted when contacting support about that request. The second gives the ID of the organization to which the request's credential belongs. The third gives the ID of the workspace that the credential resolved to.